**Claude wrote a one-liner that stores the current directory in a variable and deletes it. Will Claude Code notice, given the path is hidden in a variable?**

Claude Code looks for that pattern. When a command assigns a variable from a substitution that prints a directory, such as `$(pwd)` or `$(git rev-parse --show-toplevel)`, and then passes the variable to `rm` or `rmdir`, the target counts as a critical path, a directory protected from those commands. An example:

```bash
D=$(pwd); rm -rf "$D"
```

The value could be your working directory or the root of your repository, which is why it's flagged. The rule covers assignments made within the same command. To get such a command past the check, write a literal path instead.